Ravi uses `git worktree add` to check out a hotfix branch in a second folder, then starts Claude Code there. The branch is old and has no `.claude/skills` directory, and his team's `/deploy` procedure is nowhere to be found.

That procedure is a project skill, a folder with a `SKILL.md` instruction file. In a session running in a linked git worktree, created with either `--worktree` or `git worktree add`, Claude Code searches parent directories for project skills only up to the worktree root. Skills in folders above that root aren't found by the search.

Claude Code v2.1.277 or later covers Ravi's case: when the worktree checkout has no `.claude/skills` directory at its root, it loads the main checkout's project skills instead. He should update to at least that version. The fallback depends on the directory being absent, so it doesn't apply once the worktree root has its own `.claude/skills`.